**Allowing all, some or no skills**

To stop Claude from invoking any skill in the main conversation of a Claude Agent SDK session, pass an empty list. To permit just a few, pass their names in a list, and to open up every discovered skill, pass the string `"all"`. All three values go to the same setting on `query()`, the `skills` option.

```typescript
const options = { skills: [] };
```